**Q: Work items stuck in `stopping` during an agentpolicy stop. What clears them?**

`agentpolicy resume` does. In the openshell-policy reference (anthropics/claude-quickstarts), while a stop stands, each covered session that the Managed Agents API hands out is refused and its work item is left `stopping`, a state nothing releases on its own. `resume` force-stops those items and sends each such session `user.interrupt`, which closes the tool call it was refused on so that its next message runs. These API calls use your own credentials, from `ant auth login` or `ANTHROPIC_API_KEY`; the same goes for `stop` and the reviewer. Without credentials, all three do the rest and report what they could not do.